A consultant helping a distributor test its journal entries wants to hand-pick the riskiest items and needs to know what to look for. The audit-support skill in Anthropic's finance plugin gives a three-step method for targeted (judgmental) selection. First, the tester identifies items with specific risk characteristics:

- high dollar amounts, above a defined threshold
- unusual or non-standard transactions
- period-end transactions, which carry cut-off risk
- related-party transactions
- manual or override transactions
- new vendor or customer transactions

Second, the tester selects the items that match those risk criteria. Third, the tester documents the rationale for each targeted selection. A manual entry posted on the last day of the period would match two of the characteristics, and the consultant would record that reason. The skill warns that samples chosen this way are not statistically representative.